Because the prompt cache only matches from the beginning of a request, stable content is worth the most at the front. Claude Code arranges every request with that in mind: core instructions and tool definitions lead, then CLAUDE.md, auto memory and unscoped rules, and finally the user's messages, Claude's responses and tool results. These three groups are called the system prompt, project context and conversation layers.